Picture a build too big for one context window, where each new window would otherwise repeat the work of starting the servers and running the linters and test suites. A developer avoids this by encouraging Claude to create a setup script, for example `init.sh`, that handles those jobs gracefully. The script and the tests are written during the first context window, which receives a different prompt devoted to setting up the framework. Later windows then spend their effort working through a todo-list.